**What's the actual risk if I skip the `ANTHROPIC_BASE_URL` export and rely on the profile for our self-hosted Claude Managed Agents server?**

A request can go to the wrong place and take its contents along. With the variable unset, the `ant` CLI can send a request to `api.anthropic.com` instead of your server, including any key, secret, or other data in it. Passing or activating the `cma-server` profile, which `cma-server-admin login` writes, doesn't rule this out.

Two examples show how it happens. The `ant beta:worker` commands pay no attention to `--profile`. Other commands stop using the active profile once you've run `ant auth logout`.

Set the variable to the URL you logged in with, in each terminal you use for the server:

```bash
export ANTHROPIC_BASE_URL=https://cma.example.com
```